**I downloaded Claude Duet for Mac, and it's asking me to move it to Applications. What did I do wrong?**

The app is running from the download, where it can't update itself. To fix that, click "Quit and show in Finder," drag the app to Applications, and open it again. If your Mac asks for an administrator's password during the move, drag the app to your home folder instead.

A normal installation of Claude Duet for Mac avoids the prompt: open the file you downloaded, drag Claude Duet to Applications, then open it from Applications and sign in.